A logging helper that records the request ID of every message it receives will break on streamed output in the Anthropic Python SDK. A message assembled from a stream raises `AttributeError` when `_request_id` is read, and so does any object nested inside a response. Only the top-level returned object is the place for `_request_id`. For calls made with `client.messages.stream(...)`, take the ID from the stream object inside the `with` block, through `stream.request_id`.

```python
from anthropic import Anthropic

client = Anthropic()
with client.messages.stream(
    max_tokens=1024,
    messages=[{"role": "user", "content": "Write a haiku."}],
    model="claude-opus-5-6",
) as stream:
    request_id = stream.request_id  # no underscore here
```